**Q: New to self-hosting Claude Code. Where do I pick which of my machines a session lands on? I can't find a list of hosts to choose from.**

You don't choose a machine. In Claude Code self-hosted environments (public beta on Team and Enterprise plans, off by default), sessions are routed to an environment, never to an individual runner.

The two terms live in different places. An environment is a named group of your runners, and you manage it on the **Cloud environments** page in claude.ai admin settings. Runners are processes that you start and manage on your own infrastructure. A developer selects the environment when starting a cloud session, the session goes onto that environment's queue, and a runner with free capacity claims it.